**Does the Claude API reject images that are too big?**

*I assumed an image above the model's resolution would just error out. Mine went through fine. Why?*

By default, the Messages API shrinks an oversized image to fit the model's limits and carries on. To get a rejection, opt in on the image content block:

```json
{
  "type": "image",
  "source": { "type": "base64", "media_type": "image/png", "data": "..." },
  "transformations": { "oversized_image": "error" }
}
```

A marked image that would be resized then produces a 400 `invalid_request_error`. Automatic resizing also has a ceiling: it works only up to the API's request limits, such as 8,000 px on the longest side. Beyond those, the request fails with a validation error. Screenshots returned to the computer use and browser use toolsets in a `tool_result` are a separate exception: oversized ones are rejected, not resized.